An IT team that wants to control access to Claude's MCP connectors from a system it already runs can do so through the organization's identity provider, starting with Okta. Admins provision the connectors there. The Claude feature that makes this possible is enterprise-managed authorization, which Anthropic has made generally available.